**Before and after: guarding a Python loop that builds its own history**

A support agent uses the Claude SDK tool runner (beta) in Python with a tool, `cancel_order`, that changes real data. After each tool turn, the developer wants to add a reminder for Claude.

*Before:*

```python
for message in runner:
    tool_response = runner.generate_tool_call_response()
    runner.append_messages({"role": "user", "content": "Keep replies short."})
```

Three things are wrong. First, `generate_tool_call_response()` is called whatever the stop reason. On models later than Claude 5.5, a response that doesn't match its schema can stop with `schema_enforcement_failed`, and this helper runs that failed turn's tool calls anyway. The TypeScript counterpart, `generateToolResponse()`, behaves the same way. Second, `append_messages()` takes over message history, so the runner appends neither the assistant message nor the tool result, and both are lost. Third, state changes on every iteration, including those with no tool calls, where the loop is supposed to exit.

*After:*

```python
runner = client.beta.messages.tool_runner(
    model="claude-opus-5-6",
    max_tokens=1024,
    max_iterations=10,
    tools=[cancel_order],
    messages=[{"role": "user", "content": "Please cancel order 4417."}],
)

for message in runner:
    if message.stop_reason != "tool_use":
        continue

    tool_response = runner.generate_tool_call_response()
    if tool_response is not None:
        runner.append_messages(
            message,
            tool_response,
            {"role": "user", "content": "Keep replies short."},
        )
```

The tool now runs only on a `tool_use` stop, which is the same check to make before executing a call in your own code. The appended history holds the assistant message, the tool result and the reminder, so the turn counts and the conversation stays valid. Other turns leave state untouched, and `max_iterations=10` bounds the loop.